A 401 response is one of two events that make the beta Anthropic Rust SDK client refresh its access token; approaching expiry is the other. Between refreshes, the client keeps using a cached token. That token comes from the async function given to `credentials()` on `ClientBuilder`. In an `oauth2`-based setup, the function wraps the secret with `AccessToken::new(token.access_token().secret())` and chains `.expires_in(lifetime)` when the response includes a lifetime, returning the `AccessToken` unchanged when none is given.